Most of the time a permit-filing helper for contractors just drafts forms, but for some counties it has to click through a web portal. The developer defines all late-arriving tools inside messages and tries the same for the browsing capability.

That route is closed for two tools. During the Claude API beta `inline-tools-2026-09-15`, which lets an appended `role: "system"` message define a tool by value in a `tool_addition` block, the computer use tool and the browser use tool cannot be defined in a message.

Declare the browser use tool in `tools` on the first request, keep `tools` unchanged afterward, and add the tool by reference when the portal step arrives. A tool known from the start belongs in `tools` with `defer_loading: true`, shown later by reference. The `inline-tools-2026-09-15` header covers by-reference changes too, so the helper's custom tools can still arrive by value.